Registration details (country, number, and date) in the Enterprise Frontier Safeguards application can be skipped by public bodies, but a government link alone doesn't remove them. A separate legal entity still provides them, as does a lab, enterprise, or fund that a government owns or controls. The business check needs care too: if Anthropic's Verification Portal asks a government agency for one, the agency should speak with its account team or Anthropic support before beginning it. Enterprise Frontier Safeguards is in beta.